A delegated task depends on its inputs, so the time to check that Claude can reach them is before the request is sent. Missing access to a tool, file or thread is fixed either by asking the admin to connect the tool or by taking the task to a different channel where Claude has what it needs. A Claude Tag user who is unsure what is reachable can find out by posting this message in the channel:

```
@Claude what can you access from this channel?
```